Without a thread, a client appends Claude's reply to its history and uploads everything again. That habit causes trouble on a Claude API message thread (beta), because the server already holds the reply and performs no duplicate check. Leading with the previous response returns an error, and other repeated messages may be duplicated or rejected. Send just the new material, normally a `user` message with the next turn or with `tool_result` blocks for the last `tool_use`, in a request marked `"thread": {"type": "continue", "previous_message_id": "<previous id>"}`.